**I assumed "Sign out everywhere" in our Claude Enterprise settings shuts off everything tied to a person, Claude Code and Cowork included. Is that right?**

Only partly. "Sign out everywhere" (beta, on Claude Team and Enterprise plans) ends the member's sessions on every device and revokes their trusted devices. Claude Code and Claude Desktop sessions authorized for your organization have to sign in again the next time they're used.

Two things carry on untouched. Scheduled Claude Code routines keep running, and computers connected to Cowork stay linked. Check those separately if you are responding to a lost device or a possibly compromised account. Remember as well that the member can sign back in right away unless you also remove them from the organization or your identity provider.